**Is there a way to give Claude Code the launcher path and its arguments as a list? And how does that look in settings.json?**

Yes. When the value of `CLAUDE_CODE_PROCESS_WRAPPER` (Claude Code v2.1.208 or later, ignored on Windows) or the `processWrapper` setting (v2.1.210 or later) starts with `[`, Claude Code reads it as a JSON string array, such as `["/opt/corp/launcher", "--profile", "cc"]`.

In a settings file, the array goes inside a JSON string with its quotes escaped:

```json
{
  "processWrapper": "[\"/opt/corp/launcher\", \"--profile\", \"cc\"]"
}
```

Put it in `~/.claude/settings.json` or managed settings, because project and local settings files can't configure the launcher.